Wrapping up work on a Claude-powered cataloging tool for a used bookstore, a developer has a to-do list in no particular order: finish the summary, refresh the browsable results, and answer the owner's question about one first edition that kept getting mislabeled.

The closing sequence of an eval hill-climb, the loop that improves a Claude app against a fixed eval, gives the order. `narrative.md` is rewritten one last time with the final status table and executive summary. After that, `report.html` is regenerated one last time, using the full or lite builder just as in the loop's rounds.

The owner's question is answered from `report.html`, the artifact to open for per-case detail. With the full viewer, the developer finds the first edition's transcript there. With the lite build, it leads to trace files instead.